**Turning one sentence from Claude into streamed audio**

To get speech for a single finished sentence of Claude's reply, the Claude Cookbook notebook "Low latency voice assistant with ElevenLabs" supplies four values in Python: a voice, an audio format, the sentence and a text-to-speech model. Its format is `mp3_44100_128`, marked in the code as the free tier format, and its speech model is `eleven_turbo_v2_5`. The sentence text comes from `claude-haiku-5-5`. The method that takes these arguments is `elevenlabs_client.text_to_speech.stream`.

```python
elevenlabs_client = elevenlabs.ElevenLabs(
    api_key=ELEVENLABS_API_KEY, base_url="https://api.elevenlabs.io"
)
audio_gen = elevenlabs_client.text_to_speech.stream(
    voice_id=VOICE_ID,
    output_format="mp3_44100_128",
    text=complete_sentence,
    model_id="eleven_turbo_v2_5",
)
```